Which IAM roles should you select as key administrators or key users when creating an AWS KMS key for Claude Platform on AWS? None of them, and **Other AWS accounts** stays empty too. Full admin control for your AWS account and the access needed to use the key both come from the custom key policy prepared for CMEK (customer-managed encryption keys). That policy goes in later in the **Create key** wizard, opened from **Customer managed keys**. At the **Edit key policy** step, it replaces the existing policy text entirely.